**Supplying the Box secret on Windows PCs running Claude Desktop**

Windows devices in a third-party inference deployment of Claude Desktop provide Box's OAuth client secret by running a short script that echoes it as JSON:

```bat
@echo off
echo {"clientSecret":"YOUR_BOX_CLIENT_SECRET"}
```

Because read access to the file reveals an embedded secret, PCs that have a vault CLI or secret store should have the script pull the value from there. Saved with the `.cmd` extension, for example as `C:\Program Files\Corp\box-mcp-secret.cmd`, this file is the Windows form of the client secret helper script for Box.